Running a two-person startup that catalogs museum archives, Elin has little time to spare. Her hand-written code keeps Claude cycling through act, observe and decide, and she would rather hand off that machinery while still seeing what the agent is doing.

The Claude Platform lets her use a managed agent instead of running her own agent loop. A managed agent is sandboxed and run by Anthropic. Anthropic runs the loop and reports back through an event stream, and Elin's code consumes that stream to follow the work.

Running one's own loop remains an option, so she has a choice to make. The final section of the Claude Academy course Claude Platform 101 teaches when to run your own loop and when to let Anthropic run a managed agent, then has learners build a managed agent end to end.